Reliability in an agentic system depends on tool calls that conform to their schemas, because a nonconforming call can break a function and raise a runtime error. A developer building an agentic workflow on the Claude API can have that conformance guaranteed for responses that stop with `tool_use`. The way to get it is to set `strict: true` on the agent's tool definitions, which turns on the feature called strict tool use.